September 4, 2024 brought a deprecation notice to the Claude Platform release notes. It came about two months ahead of the retirement of the same models on November 6, 2024, and it referred readers to Anthropic's Model deprecations page. The models that Anthropic announced as deprecated on that September date were the Claude 1 models.